**Q: Where do I list the people who are allowed to sign off in a Claude Approvals policy? And will anyone I name count?**

Use a people list, which is how `.claude/approvals.yml` names accounts. You write one as the `from` value of a set under `seats` in a rule's `verdict`, or under the `findings` key, which says who may close a classifier's finding. The list can be a single item or several items in brackets:

```yaml
seats:
  - { count: 1, from: acme/payments }
  - { count: 1, from: [ana-acme, acme/security] }
```

Naming an account isn't enough to make it count. Only accounts with write access to the repository count, so a listed person without write access doesn't fill a seat.